The `agent` argument of `client.beta.sessions.create` tells a new Claude Managed Agents (beta) session which existing agent to run. The Python SDK accepts a plain ID string or a dict with `"type"`, `"id"` and `"version"` keys. Either form is passed together with `environment_id` and `async_tools`. The agent must be created beforehand, during setup rather than in the request path.

```python
# Plain ID
session = client.beta.sessions.create(
    agent=agent.id,
    environment_id=environment.id,
    async_tools={"type": "enabled"},
)

# Dict including the version
session = client.beta.sessions.create(
    agent={"type": "agent", "id": agent.id, "version": agent.version},
    environment_id=environment.id,
    async_tools={"type": "enabled"},
)
```